**If Claude Code runs several tool calls in parallel and one Bash command fails, the whole batch gets cancelled, doesn't it?**

Not anymore. A failed Bash command used to cancel other calls in its batch, but Claude Code 2.1.161, released June 2, 2026, changed how parallel tool calls handle that failure. Since that release, a failing Bash command no longer cancels the other calls issued alongside it, and each tool returns its own result independently. Suppose a batch contains three calls and the Bash one errors out: the other two still deliver their own results, and the Bash call reports its failure separately.